A solo developer of a screenplay feedback tool has a saved twelve-turn session and wants to resend it to see whether Claude Sonnet 5.5 keeps its earlier reasoning. What should the raw call look like?

The test targets preserved thinking, where the Claude API checks each replayed `thinking` block against the conversation before it. The measurement request uses a beta header and the `drop_block` behavior, which removes blocks that fail:

```http
POST /v1/messages
anthropic-beta: thinking-binding-controls-2026-08-01

{"model": "<the target model>", "max_tokens": 4096,
 "thinking": {"type": "adaptive", "block_binding": {"prefix_mismatch_behavior": "drop_block"}},
 "system": ..., "tools": [...],
 "messages": [ ...the full history with thinking blocks replayed verbatim... ]}
```

`messages` holds the whole history, and every thinking block goes back verbatim. The `system` and `tools` values stay as production sends them. Both the header and the field are required, because the field alone currently returns a 400.